"Drop a condition" and "work backwards" are two Pólya moves in `solver_heuristics.md`, part of Anthropic's math-olympiad plugin. To drop a condition, the solver relaxes one hypothesis and looks for where the result becomes false; that place is often the key step, the point where the condition is load-bearing. To work backwards, the solver starts from the goal, asks what would imply it, then what would imply that, and continues until the chain reaches something provable directly, which yields the proof in reverse.